**"Advanced Features" in the mcp-builder Node/TypeScript checklist**

"Advanced Features (where applicable)" is one group in the quality checklist of the Node/TypeScript guide in Anthropic's mcp-builder skill, written for projects already on v1 of `@modelcontextprotocol/sdk`. It has four items for a Model Context Protocol (MCP) server. Resources, which expose data through URIs, are registered for appropriate data endpoints. An appropriate transport is configured, either stdio or streamable HTTP. Notifications are implemented for dynamic server capabilities. The code is type-safe with SDK interfaces. The guide connects a stdio transport like this:

```typescript
import { StdioServerTransport } from "@modelcontextprotocol/sdk/server/stdio.js";

const transport = new StdioServerTransport();
await server.connect(transport);
```